**Q: What counts as "access controls" and "marking" in the ip-legal trade secret triage?**

The infringement-triage skill, part of the ip-legal plugin in Anthropic's claude-for-legal repository, splits access controls into three types. Technical controls are role-based. Physical controls are things like doors and badges. Organizational controls limit information on a need-to-know basis. Marking is a separate item and refers to confidentiality legends placed on documents, code and data. Both belong to the list of reasonable measures that the skill has Claude review in trade secret mode, alongside NDAs, exit interviews and return of materials, and trade-secret policy and training. The skill tells Claude to flag what exists and what is missing rather than judge adequacy.